**I'm wrapping the session resource calls of Claude Managed Agents in a small Ruby helper class. For detaching, I planned to pass `file.id`, since that's what I attached. Sound right?**

Pass the resource ID instead. Attaching a file produces a session resource whose ID looks like `"sesrsc_01ABC..."`, and that value, not the file ID, is what `delete` expects. Your helper should also account for the different argument layouts:

```ruby
resource = client.beta.sessions.resources.add(session.id, type: "file", file_id: file.id)
listed = client.beta.sessions.resources.list(session.id)
client.beta.sessions.resources.delete(resource.id, session_id: session.id)
```

`add` and `list` take the session ID as their positional argument. `delete` puts the resource ID in the positional slot and moves the session ID to the `session_id:` keyword.